# Two billing models for Claude Enterprise

Organizations on the Claude Enterprise plan are not all billed the same way. The current model is usage-based, but some Enterprise customers remain on an older seat-based plan built around two seat types, **Standard** and **Premium**. A seat is the license assigned to one member of the organization.

The clearest difference between the two models is how usage is handled. On a seat-based plan, each Standard or Premium seat comes with a per-seat usage limit. The usage-based Enterprise plan has no per-seat usage limits and no included token allowance. Its seat fee pays for access to the platform only, and everything the team consumes across Claude, Claude Code and Cowork is charged separately at standard API rates. Admins on the usage-based plan control costs by setting spend limits at the organization level and for individual users.

| | Seat-based Enterprise (older) | Usage-based Enterprise (current) |
| --- | --- | --- |
| Seat types | Standard and Premium | A single Enterprise seat |
| Per-seat usage limits | Yes | None |
| Can continue past the next contract renewal | No | Current model |

Seat-based organizations also have usage credit options. Those options stay available, as they are, until the organization migrates to usage-based billing.

The older model has an end point. An organization with Standard and Premium seats cannot carry that billing model beyond its next contract renewal, so the renewal date marks the latest point at which seat-based billing applies.